Who granted a particular share of a member-owned Plugin? In the Claude API, the answer is found on the Plugin: its `owner` is the member who gave the share. This holds whether the share went to every member of the organization, to an RBAC Group, or to one member. The object that represents each such share is `PluginShare`.